A renovation company's estimator has written that her crews "work around tenants all the time," and she wonders whether that wording is close enough to what the agency asked for. The grant-rfp-writer skill in Anthropic's Small Business plugin tells Claude to mirror the evaluators' language, meaning to reuse the exact phrase from an evaluation criterion. Its drafting reference gives the example: if the criterion says "demonstrated experience with occupied-facility work," use that phrase.

The reason is how scoring happens. Evaluators score against a sheet, often quickly, so wording that matches the criterion is easier for them to find. The reference says that making the match findable is not a trick but basic courtesy to the reader. If the estimator's solicitation carries that criterion, she puts its phrase into her response in place of her own paraphrase.